A cost report for a Claude app that shows only the dollars saved can hide that users now receive less text. If the saving came from telling the model to keep answers short, the report needs a second number: how much the median reply length changed. With both figures in view, the app's owner can weigh the lower spend against reply quality. The prompt technique that calls for this paired reporting is the brevity cap.